Elif runs long jobs in Claude Code's auto mode, where a classifier model reviews actions in her place. She wants to switch on `permissions.blockReadsOutsideWorkingDirectories` (v2.1.257 or later) but fears a return to constant approvals for `cat` commands and tangled shell one-liners.

Her connection decides the outcome. Elif connects directly to the Anthropic API with server-side review, and in that setup the classifier reviews both kinds of command instead of prompting her: recognized file-reading commands, and commands that the shell parser can't trace, such as ones that run a subshell. Unsandboxed retries are the exception and can still prompt. The same handling can also apply in plan mode while the classifier reviews commands.

Through a cloud provider, an LLM gateway or proxy, or the Claude apps gateway, or without server-side review, Claude Code can still ask her about either kind.